Jonas, a firmware developer, looks through his home directory on the team's Linux workstation and finds two folders that he never created: `~/.claude/remote/srv/` and `~/.claude/remote/ccd-cli/`. He wonders who put program files under his account.

Claude Desktop did. Jonas works on that machine through SSH remote sessions, in which Claude Desktop runs a remote server and the Claude Code engine on the host. While the `sshHostProgramsPreinstalled` key is not on, Claude Desktop puts its own copies of both programs in the SSH user's home directory, in those two folders. The home directory needs about 1 GB of space that the user can write to and run programs from.

If his administrator later preinstalls the programs in `/usr/libexec/claude-desktop-ssh` and turns on `sshHostProgramsPreinstalled` through device management, the home copies stay behind. Jonas shouldn't remove them until every device that connects has the key on and no work runs from them.